Loyalty points for a coffee-shop chain are calculated inside the chain's own backend. Its developer wants an agent to check a customer's balance before suggesting a reward, and only that backend knows the number.

A custom tool in Claude Managed Agents is the match, because it fits only when the developer's own app has to answer the calls. Defining one takes three parts: a name, a description and an input schema. Here the name could be `get_points_balance`, the description would explain that it returns a member's current points, and the input schema would ask for a member ID.

The handler code that answers each call belongs to the developer and is written by the chain's team. Other needs have other routes: the prebuilt `agent_toolset_20260401` covers shell, file and web work, and MCP servers are suggested for third-party services such as Slack.